**Q: What should I have ready for the guided form that connects GitHub Enterprise Server to Claude Code? Our instance uses a certificate from our internal CA, if that changes anything.**

The guided setup asks for two things. One is a display name for the connection, limited to 20 characters. The other is the hostname of your GitHub Enterprise Server (GHES) instance, such as `github.example.com`. Your internal CA does matter: the form has an optional field for a CA certificate, and you paste the certificate there when the instance uses a self-signed or private certificate authority. Have that certificate on hand before you select **Set up automatically**. GHES support is offered on Team and Enterprise plans.